**`tool_addition` with a full definition (Claude Messages API, beta)**

A `tool_addition` block sits in the `content` of a `role: "system"` message placed partway through a conversation. With the `inline-tools-2026-09-15` beta header, the block can define a tool by value: it carries the tool's entire definition, where otherwise it would point by name at an entry in `tools`. This covers two cases, a tool that was unknown when the conversation began and a tool whose schema changes later. The header works on the Claude API, Claude Platform on AWS, Claude Models on Google Cloud (Anthropic managed) and Microsoft Foundry, with models that support mid-conversation system messages, such as `claude-opus-5-6`.